Claude can analyze saved design inspiration images, such as pictures of kitchens a person loves, and identify the specific design style that runs across them. Pinning down the aesthetic helps the person find matching pieces and communicate the vision to contractors. After identifying the style, Claude can search across price ranges and show where it makes sense to save money and where it is worth investing.